**With sessionless MCP, does each subagent still need to fetch its own tool list?**

No. Under SEP-2567, the Model Context Protocol proposal created on 2026-03-11 that removed sessions, list endpoints such as `tools/list` no longer vary per session. The orchestrator fetches each server's list once, and every subagent reuses the cached result, inheriting it at zero cost. That brings list fetching down to `O(servers)`, meaning it grows only with the number of servers, compared with `O(subagents × servers)` when sessions were in play. Spawning more subagents adds no further list calls. SEP-2567 is a Final proposal kept as a historical record, so consult the current MCP specification for authoritative requirements.